Artifacts in chat conversations and Cowork sessions are not covered by Zero Data Retention (ZDR), the Claude for Enterprise arrangement for Claude Code inference. They are kept until deleted, unless the organization sets a retention period for them. Claude Docs and Claude Sheets count as artifacts under this rule. Within Claude Code itself, artifacts are not available when ZDR is enabled.